**If my job queue rejects a submission, so the slow tool never starts, should I let the exception propagate out of my async tool loop?**

No. Catch it and answer the call with a `failed` result, then let the loop continue. With async tools on the Claude Messages API, a slow call normally gets a `tool_result` block with `status: "running"` first. A tool that can't start gets a `failed` result instead. Handle an error in a quick tool the same way.

In the sample Python loop, an error that ends the loop triggers its `finally` block, which stops the work of every running call. If you started from one of the programs in the tutorial "Build an async tool loop", in any language, add this handling yourself, because they leave it to you for your own tools.